An average performance gain of 11%, achieved with 24% fewer input tokens, was the headline result Anthropic reported in February 2026 across the BrowseComp and DeepsearchQA benchmarks. The comparison ran web search on Claude Sonnet 4.6 and Opus 4.6 twice over, once with code-based filtering of search results and once without, and with no other tools turned on. The feature responsible for the difference was dynamic filtering in Anthropic's web search tool.